**`@Service` on `WeatherService` in the Java MCP weather server**

`@Service` is the annotation placed on `WeatherService`, the class that holds the `@Tool` methods in the Spring AI Java weather server for the Model Context Protocol (MCP). It auto-registers the class in the application context. Spring AI's auto-configuration then registers the tools with the MCP server automatically.

```java
@Service
public class WeatherService {

    @Tool(description = "Get weather alerts for a US state")
    public String getAlerts(
        @ToolParam(description = "Two-letter US state code (e.g. CA, NY)") String state
    ) {
        // Returns active alerts
    }
}
```